Whether a team experiments with AI is shaped by what its members believe about it: where they think its abilities and limits lie, and what role they see for it in their jobs. Leaders who learn these beliefs can tell where their efforts should go. In the AI fluency ecosystem, Claude Academy's framework for AI-fluent organizations, these beliefs are called mindsets, and they sit beside two other levers, skills and access.